# Memo to a new plugin administrator

You are taking over our organization-owned plugins, which live in a `manual` marketplace and are managed through the Claude Platform Plugins API. Three habits will matter most when content scans are involved.

**Treat scanning as switched on.** You may look for a field that tells you whether content scanning is enabled. The Plugins API has none. Unless you know for certain that scanning is off, work as though it is on. When it really is off, a scan normally blocks nothing and you can proceed with the version. The result stays stored, though, and it begins to count as soon as someone turns scanning on.

**Know which results clear a version.** Only `pass` and `warn` do. Handle any other result as a block. Do the same for a scan that is still `processing` when your own time limit runs out; 15 minutes is a reasonable example of such a limit. Should a later read return something different, follow the later result.

**Understand the price of a quick restore.** If a scan withholds a plugin and members lose it, you can return it to them before the fix is ready. Find an earlier version whose scan does not withhold the plugin and set `served_version_id` to it. That version becomes the served version, the one members get. This option applies to organization-owned plugins in a `manual` marketplace. It also pins the plugin, and the pin is permanent, so a fixed version is served only when someone chooses it.

That last point creates a follow-up task. Once the corrected version has been stored and its scan reads `pass` or `warn`, set `served_version_id` again, this time to the corrected version. Members stay on the earlier version until you do.